**Adding one variable made the others disappear**

Owen is porting a translation agent from Python to TypeScript. In Python he handed the agent one extra environment variable and everything worked. After he did the same in TypeScript, the agent no longer had its API key or its command search path.

The `env` option of the Claude Agent SDK behaves differently in the two languages. In Python, `env` is merged on top of the inherited environment. In TypeScript, `env` replaces the subprocess environment, so inherited variables such as `PATH` and `ANTHROPIC_API_KEY` are lost unless `...process.env` is spread into it:

```typescript
env: {
  ...process.env,
  CLAUDE_CODE_DISABLE_AUTO_MEMORY: "1",
},
```

His Python version needs no such step:

```python
env={"CLAUDE_CODE_DISABLE_AUTO_MEMORY": "1"}
```

Owen adds the spread to every TypeScript call that sets `env`.